**Troubleshooting interview debrief briefs in Claude Cowork**

A debrief brief is the document that Claude Cowork writes from interviewer scorecards so that a hiring panel can see its agreements, splits and open questions. These entries cover problems in producing one.

**The brief says nothing about gaps in the interviews.** Add "which competencies weren't covered" to the prompt. That request has Cowork check the scorecards against the competency rubric, which shows the panel where it lacks evidence. Confirm also that the rubric and interview plan are in the working folder beside the scorecards, since those files define the bar that agreement and gaps are measured against for the role.

**The layout or tone doesn't fit your team.** Put an example you like in the working folder, and Cowork follows its structure and voice.

**You don't know which parts of the draft to check first.** Include "flag anything you're not confident about" in the prompt and begin your review at the flagged points.

**You can't find `/recruiting-pipeline`.** This skill, which tracks and manages recruiting pipeline stages, ships with the Human Resources plugin alongside other recruiting skills. They come already structured to compare scorecards against a rubric and to surface agreement and splits. Add the plugin to get them. Where an admin manages plugins and it isn't available yet, the debrief prompt still works on its own.

**Cowork isn't working directly with your systems.** Set up connectors, which link Cowork to your tools, under Customize → Connectors. Permissions and access remain under your control.